One request covers both a first-time setup and a partial overwrite of Claude's settings in a Slack channel. If the channel was set up before, whatever appears in `settings` replaces the stored value, and omitted settings are preserved. The request identifies the channel by Slack's IDs, with `channel_id` taken from the channel's details in Slack:

```python
slack={"workspace_id": "T01ABCD2EFG", "channel_id": "C05HJKL6MNP"},
settings={"instructions": "Answer in the language of the question."},
```

These are the arguments of the Python SDK's `client.beta.organization.claude_tag.slack_channels.create`, which returns the channel and belongs to the Claude Tag API (beta, Claude Enterprise only).